**`access_token` and `expires_in` in a federation response**

`access_token` and `expires_in` are the values returned by a successful Workload Identity Federation exchange at the Claude API endpoint `https://api.anthropic.com/v1/oauth/token`. In that exchange, a workload submits a signed identity token, such as one issued by AWS STS `GetWebIdentityToken`. The `access_token` it receives starts with the prefix `sk-ant-oat01-`, and `expires_in` is expressed in seconds.